The agent panel that a hotel chain's front-end engineer wrote for use inside Zoom shows the right details at launch, then goes stale as the work moves on. Her code reads everything once at startup and never listens for updates.

The Contact Center web reference in the Zoom plugin, a partner-built Claude plugin in the anthropics/knowledge-work-plugins repository, covers this in its lifecycle for a Contact Center app running in the Zoom Client. After configuring SDK capabilities, reading the running context, and reading the engagement context and status, the app subscribes to two events:

- `onEngagementContextChange`
- `onEngagementStatusChange`

The reference also lists variable change events, which it marks as optional. The two named events match the two things read in the previous step, context and status. She adds both subscriptions, then follows the final step of the lifecycle, which is to maintain engagement-scoped state.